On-call at a parking garage operator, an engineer sees the signage text service return 400 errors right after a deploy. The only change in the release was a new request field choosing where the model runs.

That field is `inference_geo` on the Claude Messages API, and two conditions make a request carrying it fail with a 400 error.

The first concerns the model. The parameter is supported on Claude 4.6 and later models, and earlier models reject it. The fix is to use a supported model such as `claude-sonnet-4-6`, or to drop the parameter.

The second concerns the workspace. Its `allowed_inference_geos` setting lists the geos that the workspace can use, and a request naming a geo outside that list is refused. The fix is to request an allowed geo or to have the list changed in the Claude Console or through the Admin API.